**Briefing for reviewers: what an earnings update must satisfy before delivery**

A reviewer who receives output from the equity-research earnings command in anthropics/financial-services, Anthropic's GitHub repository for financial-services workflows, should find two things: a DOCX earnings update of 8-12 pages, and a summary. The summary highlights how key metrics beat or missed, what changed in guidance, and whether the effect on the thesis is positive, negative or neutral.

The command includes a quality checklist that Claude is meant to clear before handing these over, and a reviewer can reuse it.

*Currency of data.* Earnings data must be from the latest quarter. This links to an earlier step that the command labels critical, in which Claude searches for "[Company] latest earnings results [current year]", checks that the release is no more than 3 months old, and confirms that the transcript carries the same date as the release. Stale data is supposed to be reported to the user, followed by a search for the latest figures.

*Specific numbers.* Every beat or miss has to be quantified. Revenue and EPS (earnings per share) are compared with consensus estimates in dollars or percent, key segments are measured against expectations, and the analysis has to say why the results differed.

*Charts and citations.* All 8-12 charts must be embedded in the document. Each figure and table needs a source citation, and the sources section needs clickable hyperlinks.

*Headline items.* Guidance changes must be clearly documented, and the rating and price target must be stated upfront.